**Reaching beyond the agent's own filesystem**

The Claude Cookbook's agent tutorial series, as it stood on September 12, 2025, is arranged so that each of its three notebooks extends what an agent can do. All three concern the `claude_agent_sdk` Python package, which the last notebook refers to as the Claude Code SDK. Notebook 00 builds a simple research agent, Notebook 01 turns to multi-agent orchestration, and Notebook 02 connects an agent to external systems.

The middle step, the Chief of Staff notebook, deals with how agents are organized and governed. Readers learn memory, output styles and planning mode. They coordinate several agents through subagents, add governance with hooks and custom commands, and study enterprise-ready agent architectures. One constraint remains, however: the Chief of Staff agent interacts only with its own filesystem, just as the research agent's web search reaches only the internet.

Real-world agents often need databases, APIs and other specialized services. The Model Context Protocol (MCP), an open-source standard for AI-tool integrations, provides that connection, and Notebook 02, the Observability Agent, is built around it. The notebook first attaches the Git MCP server for local Git operations and then expands to the whole GitHub platform through the GitHub MCP server.

What results is described as an autonomous observability system. It monitors GitHub Actions workflows, gives detailed analysis of test failures, and distinguishes a real failure from a security restriction. The agent thereby takes an active part in DevOps work, shifting it from passive monitoring toward intelligent incident response.

Four lessons are credited to Notebook 02: external system integration via MCP servers, real-time monitoring and incident response, automation of production workflows, and patterns for deploying agents at scale.